A managing partner at a small advisory firm keeps a shared document of long prompts. One is for valuation models, one for research notes and one for deal screening, and her analysts paste them into Claude each morning. She would rather have ready-made finance capabilities that the team adds once.

Anthropic's financial services plugins fit this need. They are a set of open-source plugins that extend Claude with specialized capabilities for financial modeling, equity research, investment banking, private equity and fund administration. Anthropic publishes them in a public GitHub repository, and that repository is added to Claude as a plugin marketplace, meaning a source from which plugins can be added. Once the Financial Services marketplace is in place, its plugins become available to add. She starts with the financial analysis core plugin and then picks the add-ons that match the firm's work.